**The subagent model order in Claude Code**

The subagent model order settles which model a Claude Code subagent runs on when more than one source sets it. Claude Code uses the first of these:

1. The per-invocation `model` parameter, which Claude can pass as it starts the subagent.
2. The `model` field in the subagent's definition, with `inherit` counting as a value.
3. The `CLAUDE_CODE_SUBAGENT_MODEL` environment variable.
4. The main conversation's model, or, for a nested subagent, the model of the subagent that spawned it.

Turning on `CLAUDE_CODE_SUBAGENT_MODEL_FORCE` changes this, because definition fields are then ignored and Claude can't pass a model.